An identity and access administrator has spent months deciding who in his company may see which supplier data in Bitsight. Now a regional team wants to query that data through Claude, and he wonders whether the connection would let them see more than he allowed.

According to the Bitsight listing in the Claude marketplace, it would not. The listing says that the Bitsight MCP server, which connects Claude to an organization's Bitsight data, uses the user's own identity. It respects that user's Bitsight role-based access controls (permissions tied to a role), access groups, and subscriptions.

The listing draws the consequence directly: the server never reaches data the user isn't already entitled to see. For the administrator, this means that each regional team member's questions are bounded by the Bitsight permissions that person already holds.